**Q: I'm browsing anthropics/single-agent-loop-kit and found a folder called `skills/returns`. What is it for, and when does the agent use it?**

That folder holds the `returns` skill, at `examples/support-desk/single_loop/skills/returns/SKILL.md`. It belongs to the support desk example for Tamberwick Home, a made-up company, and specifically to the `single_loop/` version, where the example's agent runs as a single loop rather than as a router plus six subagents. The skill covers two things: the return policy and how to start a return. Its front matter says when to load it:

```
name: returns
description: Return policy and how to start a return. Load when a customer wants to return or send back an item, or asks whether they can.
```

A question about whether a return is possible triggers it, as does a direct request to send something back.